**Q: Our CI gate submits replayed transcripts through the Message Batches API and passes if zero items fail. Is that a valid preserved-thinking test?**

Only if every item sets the preserved-thinking field to `"error"` explicitly. The check compares each replayed thinking block with the system prompt, tools and messages that preceded it. While the field is unset, the Message Batches API never fails an item on that check: it drops the failing thinking blocks or, on some models, can let them through. It also sends no diagnosis header, so nothing there names the cause. A gate counting failures would therefore pass even when your harness rewrites history. With `"error"` set on the items, a mismatch makes the item fail.